On Claude Models on Google Cloud (Anthropic managed), memory stores for Claude Managed Agents are in beta for all models and come with two conditions. Sessions on self-hosted environments are not supported. Memory store calls also reject a pair of beta headers: `managed-agents-2026-04-01` sent along with `agent-memory-2026-07-22` produces a 400 error. The header this platform requires for memory store requests is `agent-memory-2026-07-22`. A memory store keeps agent knowledge, such as project conventions, available across sessions.